A Claude Code background session that has changed code in a worktree Claude entered preserves its work before finishing, on instruction from Claude Code, so the work survives deletion of the session and worktree. Claude commits without asking and pushes the branch when the repository has a remote. It opens a draft pull request when the task calls for one, and the `#N` label then appears on the session's row in agent view (research preview). Your own git instructions take precedence: if the task, `CLAUDE.md`, or memory says you handle committing or pushing yourself, Claude leaves git to you.